A program manager has a budget spreadsheet open and a board meeting coming, and would rather build the slides inside familiar files than copy everything into another tool. If the organization runs on Microsoft's apps, Claude for Microsoft 365 is the answer: Claude works in Excel, Word and PowerPoint, where it can turn a program budget into a board deck or a grant report draft into a finished document. A team that collaborates in Google's apps has Claude for Google Workspace, which brings Claude into Docs, Sheets and Slides to build grant budgets, draft appeals and update board slides. Anthropic presents both as part of how nonprofits can use Claude in the files they already work in.